A researcher at a university lab already pointed Claude Code at the campus certificate bundle with `NODE_EXTRA_CA_CERTS`, yet the connection still fails. This time the SSL certificate error shows the code `INVALID_PURPOSE`. She exports the bundle again and gets the same result.

For this code, the fix involves the certificates themselves. She asks her IT team to reissue any root or intermediate certificate that isn't marked as a certificate authority (CA) or that doesn't allow server authentication. Once the new certificates are ready, she replaces the old copies in her CA bundle, the file that `NODE_EXTRA_CA_CERTS` names.

While she waits, she leaves `NODE_TLS_REJECT_UNAUTHORIZED=0` unset, since that variable would disable certificate validation in Claude Code entirely.